**How to pre-warm the Claude API prompt cache (Python)**

Prompt caching on the Claude API stores a prompt's repeated opening, the prefix, for five minutes by default, and every read refreshes that lifetime. After a gap longer than five minutes, whoever sends the next request waits for the prefix to be processed cold. Pre-warming pays that cost before a user arrives.

1. Put an explicit cache breakpoint on the last block of the shared prefix.
2. Set `max_tokens` to 0 so that the model writes nothing.
3. Match the model, thinking configuration and effort of the real traffic that will follow.
4. Send the request at startup, or on a timer that fires within the cache's lifetime.

With the `anthropic` Python package, where `settings` is your dictionary holding the production model, thinking and effort parameters:

```python
system = [{"type": "text", "text": prompt, "cache_control": {"type": "ephemeral"}}]
client.with_options(max_retries=2).messages.create(
    **settings,
    system=system,
    messages=[{"role": "user", "content": "warmup"}],
    max_tokens=0,
)
```

A request with `max_tokens=0` can't stream, which is why it goes through `messages.create`.

**Expected gain.** The Claude Cookbook (November 2, 2026) tested this on Haiku 5.5 at low effort with a 146,000-token prompt, and the wait for the first answer fell from 1.0 to 0.8 seconds. Longer prompts gain more, since a cold read takes longer as the token count rises.

**When to use it.** Pre-warming suits a long prefix combined with bursty traffic whose quiet spells outlast the cache. For those spells, a one-hour cache can take the place of the timer. Skip pre-warming if steady traffic keeps the cache warm already, because then it contributes nothing but one more billed request.